Henrik has inherited a publishing company's Claude API setup and found keys of several kinds. He has been guessing from their names which ones represent a person, which represent automation and which are tied to neither.

Each `APIKey` object in the Claude API, such as the one that the Disable API Key endpoint returns, has a `key_type` field that settles this. It takes four values:

- `"user"`: the key acts as the user named in `principal`, the field that identifies whom a key acts as.
- `"service_account"`: the key acts as the service account named in `principal`.
- `"legacy_workspace"`: the key has a Workspace and no `principal`.
- `"legacy_admin"`: the key is an Admin API key, with no Workspace and no `principal`.

Henrik can sort his inventory on `key_type` and ignore the names.